**Routing Claude's four editor commands in Python**

Calls to the Claude API text editor tool can ask for four things: return a file's contents (`view`), replace text (`str_replace`), make a new file (`create`), or add text at a location (`insert`). Python code separates them by pulling the command and the file path from the call's input and branching on the command. A developer-written handler, here named `handle_editor_tool`, outlines that routing:

```python
def handle_editor_tool(tool_call):
    command = tool_call.input.get("command", "")
    file_path = tool_call.input.get("path", "")

    match command:
        case "view":
            pass  # read and return file contents
        case "str_replace":
            pass  # replace text in file
        case "create":
            pass  # create new file
        case "insert":
            pass  # insert text at location
```